**Having Claude author a plugin's eval cases with you**

You don't need to write eval cases by hand. In a guided Claude Code session, Claude can read your plugin, ask about what it ought to do well, suggest cases along with graders to score them, and write the files. It finishes by running those cases and going over the grades with you, to confirm the graders match your own judgment. This authoring interview starts when you run `claude plugin eval init` in a terminal without `--bare`, on v2.1.269 or newer.